A frontend developer at a small film festival has two weeks to put trailers on the festival's React site, with subtitles and a short ad before each clip. The team already uses Bitmovin's player, and she wants her AI assistant to know how that player is wired in before she starts asking questions.

The Bitmovin plugin, listed in the Claude plugin marketplace on claude.com, is made for this. It teaches Claude how to integrate the Bitmovin Web Player SDK, covering both v8 and Player Web X. Its stated scope is installation, DRM, ads, analytics, subtitles, patterns for React, Next.js and Vue, and common pitfalls. Her subtitle, ad and React questions all fall within that list. The listing is at https://claude.com/marketplace/plugins/bitmovin.